Changing a field's label, altering whether a field is required, or activating and deactivating a page layout are Zoho CRM tasks that Claude can carry out in conversation. Building new custom modules and custom fields belongs to the same group, along with managing page layouts generally. The Zoho CRM connector provides these abilities, and its Claude marketplace listing names the capability customization.